Fatima administers accounts for a retail chain's engineering group. She plans to create workspaces, add people to them, and set up organization-wide webhooks from Terraform, and she needs to know what level of access to request.

In the Anthropic Terraform provider, the credential depends on the resource. Workspaces, workspace members, external keys, and external storage accept either of two credentials: a profile with the `org:admin` scope or an Admin API key. A profile here is a named `ant` CLI login.

Organization webhooks add a condition. They need an Admin API key, or a profile with the `org:admin` scope that is tied to the default workspace. An `org:admin` profile tied to another workspace meets the rule for workspaces and members but not the rule for webhooks. An Admin API key meets both rules, so it covers everything on Fatima's list.